**Q: We built a couple of MCP connectors in-house. My understanding is that Claude's enterprise-managed auth isn't limited to big-name vendors and ours could support it too. Right?**

That's right. Claude's enterprise-managed auth is the first implementation of the Enterprise-Managed Authorization extension to the Model Context Protocol (MCP), and it is built on an open standard. Because of that, any connector can support it, and Anthropic explicitly includes the custom connectors that a company's own teams build. Anthropic also says that connectors supporting the standard all work the same way for every Claude customer, whether they come from an outside provider or from an internal team.